`/create-design-system-rules` is a command in the Figma plugin for Claude Code. It generates custom guidelines that encode a team's development conventions.

```
/create-design-system-rules
```

The plugin's listing in the Claude plugin marketplace also includes a related example prompt, written in ordinary language for a React codebase: "Create design system rules for my React project".